**Q: Why would the S&P Global plugin's equity research tear sheet show normalized EPS in its estimates instead of GAAP EPS?**

The tear-sheet skill in the S&P Global plugin (anthropics/financial-services) tells Claude to use normalized/adjusted EPS where available, on the grounds that GAAP EPS can be distorted by one-time items and is less useful for forward estimates. That figure sits in Consensus Estimates, the part of the Equity Research Tear Sheet showing what the Street expects. Its table covers three metrics for a fiscal year and the year after:

| Metric | FY[year] Est. | FY[year+1] Est. |
|---|---|---|
| Revenue | | |
| EPS (normalized) | | |
| EBITDA | | |